**Where Claude's Research feature searches**

Research, the Claude feature for in-depth analysis, searches in two places: the user's tools and the web. It is not limited to web results. For a person planning a career, this means an investigation of target roles and companies can draw on both at once. Research is turned on from the (+) menu in the chat bar, and it delivers its findings as a thorough report with source citations.